**Review of a missed alert: eleven attestation changes, split across two runs**

*Scenario.* A team stores Security posture activities from the Compliance API Activity Feed in its security information and event management (SIEM) system and runs this query to catch one person making unusually many attestation changes:

```sql
type == "org_security_control_attestation_updated"
AND actor.type == "user_actor"
| group by organization_uuid, actor.user_id over a sliding 1 hour of created_at
| where count(distinct id) >= 10
```

One user made eleven changes in forty minutes. Seven were stored before a run. The other four arrived late and were stored after it. No alert fired.

*Cause.* The team counted only activities stored since the last run, which is the default range for other Security posture rules but not for this one. The first run saw seven and the second saw four.

*Correction.* The burst rule separates two questions. Whether to alert depends on the group holding at least one activity stored since the rule's last run. What to count is every activity that was stored, old or new. With that logic, the four late activities join the seven earlier ones and the count reaches eleven.

*What stays the same.* The window remains on `created_at`. It measures the person's pace, whereas the time of storage would measure the pace of ingestion. Activities are still deduplicated by `id` before any counting, so one activity stored twice cannot push a group over the threshold.

*Open item.* The team had copied the threshold of 10 and the 1-hour window unchanged. Both are examples, so the team will choose values from its own attestation activity.